The Usage credits section in Claude's Settings > Usage is where a Pro, Max, or Ultra subscriber turns on pay-as-you-go use beyond plan limits. Clicking the toggle in that section enables the feature. The subscriber then sets up a payment method if none is configured and configures spending preferences. Credits also have to be purchased: click "Buy usage credits," choose an amount, and click "Continue." Claude shows the expiration date of the purchase before it is confirmed.